A streaming handler for extended thinking that checks only for `thinking` and `text` blocks overlooks a third case. In the Claude Cookbook's Python example for Claude Sonnet 5.5, an ordinary thinking block ends with a line giving its character count, while the third kind ends with a bare notice and no reasoning shown. That kind is `redacted_thinking`. The excerpt below runs inside `for event in stream:`, where `current_block_type` holds the open block's type and `current_content` holds its accumulated text.

```python
if event.type == "content_block_stop":
    if current_block_type == "thinking":
        print(f"\n[Completed thinking block, {len(current_content)} characters]")
    elif current_block_type == "redacted_thinking":
        print("\n[Redacted thinking block]")
```